A sheet-music transposing agent works purely on local files, and its developer wants the sandboxes offline. The puzzle is how a pod with no name lookups finds the server that gives it work.

Self-hosted Claude Managed Agents on Kubernetes handles this in `closed` mode, which has no DNS, by taking the server's name and IP address from `closed.hosts`. After installing the server, print its address:

```bash
kubectl -n cma-server get svc cma-server -o jsonpath='{.spec.clusterIP}'
```

Put the result in this block, which replaces all of `egress` in `cma-values.yaml`:

```yaml
egress:
  mode: closed
  closed:
    hosts:
      - name: cma-server.cma-server.svc
        address: 10.96.0.20   # your server's address
  cmaServer:
    pods:
      namespace: cma-server
      matchLabels:
        anthropic.com/role: server
    port: 8400
```

With `earlierNames: true` in the server values file, the Service is `cma-onprem` in both places. Switching an existing install to `closed` permanently deletes every session's `/workspace` files, so copy what you need first.